# Timeline of a Binder Gauntlet session on a cluster

This sequence follows Route B of Binder Gauntlet, the binder design guide in Anthropic's anthropics/life-sciences repository, in which Claude Code submits each GPU step as a batch job. The route is written down but not yet run on a customer's cluster.

**Beforehand.** The user completes Route A, on a single GPU, once so that `TOOLS.md`, the file describing how each tool is called, is proven.

**First message.** The user pastes in the guide's six rules: stay in the box; name, label and remove narrowly; bounded jobs only; one job per tool per batch of candidates; on failure, change something; and pull back tables and selected models.

**Submitting work.** The rules have the session send one job per tool for a whole batch, never one per candidate, since a model load costs more than scoring an additional complex. It runs several jobs together only within the GPU quota the user stated.

**While long steps run.** They stay in the background. The session reads earlier results and keeps the report current.

**When a job fails.** The session checks the status reason, such as `DeadlineExceeded`, `OOMKilled` or a non-zero exit, along with the tail of the log. It writes one line on the cause and the planned change before resubmitting, and does not repeat an unchanged command.

**As results arrive.** Tables and selected models come back, and whole prediction folders do not. `designs.csv` and `report.md` stay current in the working folder.

**At the end.** Nothing is left running. The session removes the run's utility pod, the small pod used for copying files, by name. The work volume stays until the user has copied what they need, and is removed by name only when the user says so.